Does a CI script need its own code to swap GitHub's OIDC token for a Claude API access token? Not when it uses an Anthropic SDK and the GitHub Actions job defines the Workload Identity Federation environment variables. The swap happens at the first request, using the JWT found through `ANTHROPIC_IDENTITY_TOKEN_FILE`. The SDK then keeps the access token cached and renews it before it expires. A Python script gets this behavior by creating the client without credentials, as `anthropic.Anthropic()`:

```python
import anthropic

client = anthropic.Anthropic()  # no credentials passed
message = client.messages.create(
    model="claude-opus-5-6",
    max_tokens=1024,
    messages=[{"role": "user", "content": "Write a one-line build greeting."}],
)
```